Mei's startup does most of its work on Google Cloud, so she assumes its Claude calls go through Google too. She is trying to decide whether she has the Google managed or the Anthropic managed service and neither description seems to fit. Her code sends requests to `api.anthropic.com` with an API key.

That detail settles it: she has neither. Google Cloud sells Claude as two services. In Google managed, Google operates the Claude models as part of Agent Platform (formerly Vertex AI). In Anthropic managed, Anthropic operates the Claude API. Someone who calls `api.anthropic.com` with an API key is using neither of them.

The label "Anthropic managed" can mislead here, since it names a service sold by Google Cloud. A direct call to `api.anthropic.com` with a key is not that service, and the Agent Platform setup steps for Google managed don't describe Mei's arrangement.